Projects in the Claude apps give you a caching benefit against your plan's usage limits. Documents uploaded to a project are cached, meaning they are kept for future use, and cached portions count less against your limits than new content when you reference them again. For that reason, Anthropic's advice is to use a project for anything you expect to reference multiple times. The cache expires after a period of inactivity, so the first message after a long break counts the project's content in full again.